**Self-test: true or false on project spend reports**

Each statement concerns the Usage and Cost Analytics API's beta reports by claude.ai project and project tag. A project tag is a label on a project, such as `cost_code` with the value `CC-4410`.

**1. A Claude Console organization can group its cost by claude.ai project tag.**
False. These reports belong to Claude Enterprise organizations only. A Console organization uses the same API to break cost down by workspace.

**2. An `amount` of `"30000.000000"` is thirty thousand dollars.**
False. Amounts are decimal strings in cents, so this one is $300.00 USD, just as `"86400.000000"` is $864.00 USD.

**3. Correcting a project's tag value today leaves last week's usage under the old value.**
True. Usage is counted toward the value in place when it occurred, and setting, changing or removing a tag moves nothing that came earlier.

**4. Getting a CSV file of spend by tag requires calling the API.**
False. The spend by project or tag page in claude.ai admin settings (claude.ai/admin-settings/usage/projects) supplies totals and a CSV file without code, limited to the periods it offers.

**5. Project reports are the way to cap what each member spends.**
False. Per-member spend limits are the job of the Spend Limits API.

**6. One cURL request always returns the full report.**
False. With cURL, you resend the request with `page` set to the response's `next_page` until `has_more` is `false`. The SDK and the `ant` CLI do this paging on their own.